**Q: So I pulled our Claude Tag Slack channels with Terraform, and I'm seeing what each channel has saved for itself. What I'm really after is what's actually in effect once the higher-level settings kick in. Can I get that?**

Set `include_inherited = true` on the `anthropic_beta_claude_tag_slack_channels` data source in the Anthropic Terraform provider.

```hcl
data "anthropic_beta_claude_tag_slack_channels" "effective" {
  slack_workspace_id = "T0123ABCD"
  include_inherited  = true
}
```

With `true`, each item's `settings` holds what applies in the channel once the settings levels above it are taken into account, and every member of `sources` names the level that a value comes from. When `include_inherited` is `false` or left out, `settings` holds only what each channel itself stores, which is the view you were getting.